The **Workload identity provider** field in Claude Tag's **Connect a Google Cloud identity** dialog identifies the Google Cloud provider that accepts Claude's identity token. It takes `//iam.googleapis.com/` followed by the provider's full name as Google reports it:

```text
//iam.googleapis.com/projects/123456789/locations/global/workloadIdentityPools/claude/providers/agents
```

The `123456789` segment is the project number, which appears on the project's dashboard in the Google Cloud console. The project ID doesn't belong there. Claude Tag stores the value as typed, and that value is the token's audience.